An escape-room company generates hints with Claude Haiku 5.5 on weekdays and is trying Claude Sonnet 5.6 for weekend crowds. Its code rewrites earlier room-status messages, and the developer assumes that an exception handler will catch any trouble.

An exception handler covers only half of it. On the Claude API, both models have preserved thinking, so a request that returns thinking blocks gets a prefix check, which fails if `system`, `tools`, or earlier messages changed. Whether a failure yields a 400 error depends on the model. With `prefix_mismatch_behavior` unset, Claude Sonnet 5.6 returns a 400 error, while Claude Haiku 5.5 may return one or may not. In the no-error case, the failing blocks reach the model, are billed, and hold reasoning about content that has since changed. Message Batches API items with that setting unset get no error, and the API can drop the failing blocks. Defensive code handles both outcomes.